`ANTHROPIC_API_KEY`, `ANTHROPIC_AUTH_TOKEN` and `ANTHROPIC_IDENTITY_TOKEN` are unset in Anthropic's sample Python session for the Claude API bash tool, so the commands Claude requests don't inherit them. The session starts `/bin/bash` through `/usr/bin/env` and passes one `-u` argument pair per variable:

```python
keys = ["ANTHROPIC_API_KEY", "ANTHROPIC_AUTH_TOKEN", "ANTHROPIC_IDENTITY_TOKEN"]
unset = [arg for key in keys for arg in ("-u", key)]
self.process = subprocess.Popen(
    ["/usr/bin/env", *unset, "/bin/bash"],
    stdin=subprocess.PIPE,
    stdout=subprocess.PIPE,
    stderr=subprocess.STDOUT,
    start_new_session=True,
    text=True,
)
```